**Do I have to write code that pulls a fresh SWA token before every Claude API call? I'd love to avoid building a refresh loop.**

You don't need one. In the file-based setup for Idira Secure Workload Access (SWA), a tool called spiffe-helper does that work. It asks the SWA Agent for a JWT-SVID (the short-lived token carrying the workload's SPIFFE ID), saves it to a file, and swaps in a new one before the old one expires. The Anthropic SDK reads that file and uses its contents for Workload Identity Federation.

If you would prefer to fetch the JWT-SVID in your own code, use a token provider, a function passed to the SDK that gets the token from the agent. That route needs a third-party SPIFFE library and isn't offered in every language.